Remote session endpoints, under `/v1/compliance/apps/sessions/remote` in the Compliance API, return sessions that run in the cloud in Anthropic-managed environments. That group includes Cowork sessions started on claude.ai web or mobile and Claude Tag sessions started in Slack. Claude Tag sessions can also run on a self-hosted runner pool, and the remote endpoints return those as well. Access is limited to Claude Enterprise organizations, and coverage of some products is in beta.